A logistics company is building an agent that reorganizes shipment manifests. The files sit on the company's own servers, and the scripts that process them call internal services. The team is happy for Anthropic to run the agent, but wants the commands to execute on company machines.

Self-hosted sandboxes, a beta feature of Claude Managed Agents, match this split. By default an agent's tools execute in Anthropic-managed cloud sandboxes. A self-hosted sandbox relocates that work to infrastructure the company controls, so tool execution, files, and network egress stay there. Anthropic continues to run the agent itself.

A similarly named option does more. Self-hosted Claude Managed Agents puts the entire Managed Agents service on your own infrastructure, not just the sandboxes. This team only needs the tool side moved, so self-hosted sandboxes are the right choice.